From her laptop, Lucia had Claude ask her cloud session how far it had got with an accessibility audit. Twenty minutes later her terminal is still silent, and she is about to send the question again.

She doesn't need to. With Claude Code's cross-session messaging, where Claude writes text to another of your sessions, the message still arrives at a cloud session. What the cloud session can't do is use the `SendMessage` tool to answer a message from another machine. This holds even when the message carries a reply address, the address a receiving Claude normally uses to write back, and it also holds for a cloud session on a self-hosted runner.

To see the answer, Lucia opens [claude.ai/code](https://claude.ai/code) and reads the cloud session's response in its transcript.